`GET /v1/organizations/spend_limits/effective` is the Claude Enterprise Admin API endpoint that lists each current member's effective spend limit and period-to-date spend. It requires the `read:spend_limits` scope. The response's `data` array holds one SpendSummary (a computed per-member report row) for each member, ordered by join date with the newest first, and ex-members are not listed. `next_page` is an opaque cursor that is `null` on the last page. Members with no per-user override show a `source.type` of `seat_tier`, `rbac_group` or `organization`. The API is in public beta for Enterprise plans with usage credits enabled.